**Tying financial figures to a specific filing in the Research Desk**

Revenue, growth and margin figures reported by a Research Desk analyst agent have to trace back to one document, the latest 10-K or 10-Q that the company filed. The agent's JSON scorecard names that document through `filing_form`, `fiscal_period` and `filing_date`. Beyond their origin, the numbers need to agree with one another, and anything calculated, namely growth and margins, has to be arithmetically plausible in light of the values the company reported. Anthropic's workshop sample in anthropics/cwc-workshops sets this out in `research-desk/prompts/analyze_rubric.md` under the criterion "Numbers are grounded".